**Can a thinking block from someone else's account be ignored even though I never touched the history?**

Yes. The Claude API can leave out a `thinking` block that another account produced if that account is no longer in good standing. Your request still succeeds, and the model answers without that block's reasoning. This applies to requests to Claude Fable and Claude Mythos models, Claude Opus 5, Claude Opus 5.5, Claude Opus 5.6, Claude Sonnet 5.5, Claude Sonnet 5.6 and Claude Haiku 5.5. The cause is where the block came from, not an edit, so fixes aimed at history changes, such as keeping messages append-only, don't help here.